Seeing which work items an environment holds takes a GET request to the environment's `work` path in the Claude API. The caller fills in `{environment_id}` with the ID of the environment to inspect:

```
GET /v1/environments/{environment_id}/work
```

Within the beta Environments API, this request is the endpoint named List Work Items.